**Q: Could someone paste a complete curl command for changing a telemetry destination on Claude Platform on AWS? I keep assembling it from fragments and I'm never sure I have every piece.**

Here is the full pattern for the beta Update a Telemetry Destination operation, which edits an OpenTelemetry export endpoint, on Claude Platform on AWS:

```bash
curl https://aws-external-anthropic.$AWS_REGION.api.aws/v1/organizations/telemetry_destinations/$DESTINATION_ID \
    -H 'Content-Type: application/json' \
    -H 'anthropic-version: 2026-10-21' \
    --aws-sigv4 "aws:amz:$AWS_REGION:aws-external-anthropic" \
    --user "$AWS_ACCESS_KEY_ID:$AWS_SECRET_ACCESS_KEY" \
    -H "x-amz-security-token: $AWS_SESSION_TOKEN" \
    -H "anthropic-workspace-id: $ANTHROPIC_AWS_WORKSPACE_ID" \
    -d '{}'
```

Don't run it with the empty `{}` body, since an update must send at least one field. To rename the destination, for instance, use `-d '{"display_name": "Staging collector"}'`. Fields you omit keep their stored values, with one exception: changing the endpoint's hostname or port removes the registered headers. `$DESTINATION_ID` is the destination's `tdst_...` ID.